How close a given model's traffic comes to its input tokens per minute (ITPM) or output tokens per minute (OTPM) limit is something the Claude Console charts model by model. Switching to another model is done with a dropdown in the upper left corner of that area. Anyone with the Developer, Billing, or Admin role finds this comparison at platform.claude.com/usage, in the Usage page's separate section on rate limit use.